The identity team at a travel company has finished its part and sent Luis a client ID. His job is to make Claude Code on every laptop aware of both the LLM gateway and the company's login service, so that developers can use their work accounts.

The `inferenceIdpOidc` setting, which requires Claude Code v2.1.347 or later, describes the identity provider. It goes in `managed-settings.json` with the gateway address. For Okta it looks like this:

```json
{
  "env": {
    "ANTHROPIC_BASE_URL": "https://llm-gateway.example.com"
  },
  "inferenceIdpOidc": {
    "clientId": "YOUR_CLIENT_ID",
    "issuer": "https://YOUR_ORG.okta.com",
    "redirectPort": 53180
  }
}
```

Luis substitutes his client ID and organization name. A subsidiary on Microsoft Entra ID needs two changes to the file: `redirectPort` is left out, and `issuer` becomes `https://login.microsoftonline.com/YOUR_TENANT_ID/v2.0`.